To sign people in with their Claude accounts, a connector developer's server has to prove its own identity, and it does so with either a client secret or a signed JWT. The identity that the server authenticates as is registered in the developer's Claude Console organization. For the signing in with Claude beta on MCP connectors, that required registration is the OAuth app.